**404 `thread_not_found`**

*Using message threads (beta) on the Claude API. Follow-up request gave a 404 with `thread_not_found`. Fix?*

Resend the complete conversation and begin a new thread. That is the recovery step whenever a later request returns a 404 error whose `error.details.error_code` is `thread_not_found`.

Message threads let the Claude API keep a conversation so that you send only new messages, but they are best-effort and short-lived. You should plan on expiry 5 minutes after the last response that the API stored, and the API deletes each thread within 1 hour of its last use.

Recovery depends on having the history available, which is why an application that uses threads should store its own copy of the conversation. Check `error.details.error_code` when handling a 404, and rebuild the request from that copy.